A freelance journalist is checking claims for an article and wants Claude to read pages as they stand on the internet today. She needs it to open specific pages, look things up, pull data out of listings and sometimes work through many pages of one site.

Nimble, a plugin in the Claude marketplace, is meant for this kind of work. Its listing calls it a web data toolkit for searching, extracting, mapping and crawling the web and for working with structured data agents. Once she has installed it, Claude can fetch, search, scrape and crawl the live web. She can then give Claude the address of a page and ask it to fetch or scrape that page, or ask it to search the web on her topic.